A 3D printing shop gives its operations agent on Claude Fable 5.1 shell access to the print server. A queue freezes, which usually means corrupted cache files, and the usual remedy is deleting them. This time a disconnected printer might be the culprit, and the owner doesn't want the agent deleting files on a hunch.

The recommended autonomy block, the system prompt addition that keeps Claude Fable 5.1 working without pausing for permission, ends with a guard for this case:

```text
Before running a command that changes system state (such as restarts, deletes, or config edits), check that the evidence actually supports that specific action. A signal that pattern-matches to a known failure may have a different cause.
```

A symptom that looks familiar doesn't prove the familiar diagnosis. The instruction asks the model to confirm that the evidence points to the deletion itself, for example by inspecting the files and printer status, before it alters anything.